**Questions and answers on Juno's product choices**

*What is Juno?*
Juno is an AI health assistant for people with chronic illness, profiled in an Anthropic customer case study. Its voice and text agents run on Claude, and it took shape during Y Combinator's Spring 2026 batch.

*How does a two-person team decide what to build next?*
The founders talk to users directly. They hold between five and ten user calls each day, and those calls shape the next steps for the app.

*Why not keep adding features to one general app?*
A generalist app can only stretch so far. In the words of co-founder and CEO Marshall Gould, "The more that you do, the less useful the app becomes."

*What is Juno doing about that limit?*
It is moving toward generative UI, meaning a user interface that reshapes itself for each condition. Two examples are a period-tracking section for endometriosis and, for POTS, live blood pressure tied to energy. This is a direction in which the company is moving.

*Does Juno put a price on the problem of getting diagnosed?*
It does. The company's own figures place the cost of obtaining a chronic illness diagnosis in the U.S. on the order of $30,000 per patient, in a process that Juno describes as often slow and expensive.